**Q: If I give Anthropic's enterprise-search plugin a vague query, it just picks the likeliest meaning and starts searching, right?**

A: No. When a query could mean multiple things, the plugin's search skill (in the anthropics/knowledge-work-plugins repository on GitHub) tells Claude to ask one clarifying question before it searches. The skill's example lays out the possible interpretations as a numbered list whose last option is "Something else?":

```
"API redesign" could refer to a few things. Are you looking for:
1. The REST API v2 redesign (Project Aurora)
2. The internal SDK API changes
3. Something else?
```

The instruction calls for a single question, and it comes ahead of any search across connected tools such as chat, email or cloud storage.